**Q: I'm in marketing and lose whole days refreshing reports. Has anyone in a role like mine gotten real time back with Claude Tag?**

Daisy Zhang, head of growth marketing at the video editing company Descript, is one example from Anthropic's November 2026 Claude Tag guide for startups. Claude Tag lets teammates tag @Claude in Slack to ask questions and assign work. Zhang said: "I used to write complicated SQL and refresh the numbers by hand every week or month. Now I’ve replaced several data-team dashboards with my own Claude artifacts, and I no longer refresh them by hand." The guide reports that her recurring reporting prep went from days to hours.